A Zoom meeting's passcode can be read from the invite details or obtained through the Meetings API, and a macOS Meeting SDK app needs it only conditionally. The environment variables reference for the macOS Meeting SDK, included in the Zoom plugin for Claude in the knowledge-work-plugins GitHub repository, assigns this passcode to the variable `ZOOM_MEETING_PASSWORD`.